# Version numbers to know for Claude Desktop v19.28495.1

Three Claude Code version numbers appeared in the 2026-12-15 release of Claude Desktop, and each answers a different question.

| Version | Role | Scope |
|---|---|---|
| 2.1.347 | Bundled version, and the one SSH hosts needed | Code sessions over SSH |
| 2.1.341 | Oldest accepted through your own launcher on an SSH host | Third-party (3P) deployments |
| 2.1.308 | Oldest a session starts on when the download fails | 3P deployments |

**2.1.347** came paired with the SSH helper version beginning 1934eedc486e. Administrators who self-install on SSH hosts or run a mirror had to have both in place before computers updated. Updated computers might otherwise fail to start or reach SSH sessions there.

**2.1.341** is a floor beneath a sliding window. An SSH session launched through the organization's own launcher could accept a Claude Code as many as ten releases older than Desktop's request, never going below this number. Launchers based on Anthropic's sample require an update before they benefit.

**2.1.308** matters when the app can't fetch the current Claude Code. Sessions stopped starting on anything older. A network that blocks the download should allow `downloads.claude.ai`, or macOS and Windows computers can use the offline installer.

The Desktop version itself gated one 3P feature. The release added Claude Platform on AWS and Claude Models on Google Cloud (Anthropic managed) to the Admin Console's inference providers. Google sign-in for the Google Cloud option is configured only after all computers have this version: `inferenceCredentialKind` becomes `interactive`, a desktop-app OAuth client goes in `inferenceVertexOAuthClientId` and `inferenceVertexOAuthClientSecret`, and models go in `inferenceModels`.